No breaks on the first run can look like proof that an application never edits its history, but the cause may be the sample. The Claude API's preserved-thinking check, on models such as Claude Mythos 5.1, examines only thinking blocks that a request replays. Captured conversations that replay none will score perfectly however the harness behaves. The number to read first on every run is therefore how many thinking blocks were replayed, and `drop_block_probe.py` warns about any conversation whose maximum replayed-thinking count is zero.